An oversized screenshot sent back to Claude's browser use tool is rejected rather than shrunk, and zoom images are treated the same way. Resizing is your application's job, and it has a second half: if an image was reduced to half size, a click at (300, 200) must be dispatched at (600, 400), applying the inverse factor. Two ceilings decide what counts as oversized for `browser_toolset_20260801`: the image size limits of the model in use, and a tighter per-image limit for requests containing more than 20 images.